"Uninstall app" in the Google Admin console removes Claude for Google Workspace, the beta Claude sidebar for Docs, Sheets, and Slides, from an organization. The admin navigates to Apps, then Google Workspace Marketplace apps, then Apps list, selects "Claude," and clicks "Uninstall app." The change applies to all users, and it takes effect the next time each of them reloads a file.